At month's end, Sabine, a part-time bookkeeper for a dental supplies GmbH, has a bank statement in hand and a manager asking what is still unsettled. She would like to ask these questions in plain language instead of clicking through ledgers.

The Legistry connector in the Claude marketplace covers this bookkeeping work for GmbH and UG companies whose data is in Legistry. According to its listing, Claude can view accounts (Konten), account sheets (Kontoblätter), item lists (Postenlisten), open items (offene Posten), bank accounts and payments. It can also record payments from bank statements.

Sabine can ask for the open items or an account sheet, and Claude uses read-only tools without asking back. When she has it record a payment from the statement, that is a change, so Claude requests her permission first. The payment is entered only as a booking, since Legistry executes no bank transfers.